Tom asked Claude where his money went last month, and Claude answered using the accounts he linked in Personal Finance. A friend likes the budgeting approach and asks for a link to the chat. Tom has heard that shared chats leave out attached files and raw tool data, so he assumes his numbers are left out too.

That assumption is wrong for anything written in the conversation. If Claude used linked accounts in Personal Finance, the shared snapshot displays Tom's messages and Claude's responses, and that includes any figures from his accounts. A chart or artifact that Claude made can appear as well, with its figures. Since anyone with the link can view the snapshot, Tom can read through the chat first and decide whether those amounts are ones he wants to show.